**Worked example: four Claude messages on one afternoon**

Two colleagues, Priya and Tom, both use Claude on paid plans. Tom has access to usage credits and has enabled them in Usage settings. Priya has not enabled them.

Midway through a long editing job, Priya sees "Approaching 5-hour limit." This is a usage limit warning. It means she is nearing her plan's limit within the current five-hour session.

She keeps working and hits the limit. Claude now shows "5-hour limit reached - resets [time]," with the reset time filled in. This message is blocking, and the time it states is when she can use Claude again.

Tom reaches his own limit a little later, but his message is worded differently: "5-hour limit resets [time] - continuing with usage credits." He sees this version because he is a paid user with usage credits enabled. It appears only for members who have access to usage credits.

Later, Tom sends a message and gets a fourth notice: "Due to unexpected capacity constraints, Claude is unable to respond to your message. Please try again soon." He first assumes it relates to his plan limit, but the cause is different. Capacity issues occur when Claude's infrastructure experiences high demand system-wide. They are not outages, because the system is operating normally while it handles demand across all users. The condition is temporary and usually clears as demand shifts over the day, so Tom waits a few minutes and tries again.